**We're about to unpause an agent on our Docker Compose install of Claude Managed Agents. Some sessions have been idle for ages. How much time do I have to rescue their files afterward?**

Possibly very little, so do it beforehand. On a self-hosted Docker Compose deployment, the next check after you unpause can delete any `/workspace` volume that is past the idle limit. That check runs hourly or at a restart, so it may come soon after your unpause request. The limit is set by `CMA_SANDBOX_WORKSPACE_KEEP` in `.env` and defaults to 7 days, and time spent paused can count toward it. Just before unpausing, have an administrator reset the idle time by sending those sessions an update session request with no changes. You can also copy the files first.